The operations lead at a small architecture practice wants to add one more tool to a Claude Tag group that already has several. She wonders whether she can send only the new one.

Sending only the new one would drop the others. In Anthropic's beta organization API for Claude Tag, a Bundle's Plugins are changed through Update Bundle Plugins:

```
POST /v1/organizations/claude_tag/bundles/{bundle_id}/plugins
```

The request's `plugin_ids` field behaves in three ways. A list replaces the Bundle's whole list of Plugins. Null or an empty list clears the list. Leaving `plugin_ids` out changes nothing.

To add one Plugin, she puts the identifiers of every Plugin she wants to keep in `plugin_ids`, together with the new one. A GET request to the same path gives her the identifiers the Bundle currently holds. She should also avoid sending null to mean "no change", since null empties the list.